A university lab's literature review app returned an odd summary of several hundred papers. The developer wants to see how the agent divided the job and merged the findings, and has been inferring it from worker activity.

In Claude Managed Agents (beta), that plan is the workflow, a program the agent writes to run many agents and combine their results. The agent can be asked to show it. The developer waits until the run has ended and the session is `idle`, then sends a `user.message` like this:

```text
Print the workflow that you started the run with, word for word, in one code block. Do not start another run.
```

The message has two parts: it asks for the workflow verbatim, and it tells the agent not to launch a new run.